`networking.allow_package_managers` is a setting in the Claude platform's beta Environments API that matters when an environment uses `limited` networking. In that case, specifying packages through the `BetaPackagesParams` object, which lists the packages and optional versions available in the environment, requires this setting to be `true`.

```
networking.allow_package_managers: true
```